# Design note: refusal handling for services in several languages

**Context.** A team runs three services that call Claude's Messages API through the SDKs, written in Go, Java, and TypeScript. The API can't retry refusals for the team's model and platform combination, and the team wants to select its own fallback models.

**Decision.** Each service will use client-side fallback, a beta feature implemented as SDK middleware, meaning code that executes around every request. After a refusal, it tries the request on the next model from a list the team provides.

**Fit.** The team's situation matches what the feature is meant for: calling through an SDK where the API can't retry, wanting one setting for all of a client's requests, and wanting to choose the fallback models while keeping a conversation on the model that answered.

**Language coverage.** All three languages have the middleware. So do the Python, C#, PHP, and Ruby SDKs, which leaves room for future services.

**Platform coverage.** Beta availability spans Microsoft Foundry, Claude Models on Google Cloud in both its Anthropic managed and Google managed forms, Claude Platform on AWS, Amazon Bedrock, Amazon Bedrock (bedrock-runtime), and the Claude API.

**Maintenance.** Configuration happens one time, on the client. Request handlers carry no retry logic, and users still get an answer when a fallback model provides one.

**Billing.** The services cache their conversations. Because the middleware automatically redeems fallback credit, a cached conversation that is retried on another model isn't charged as a second cache write, and the team writes no redemption code.